A pension actuary has to value payments due many years from now in today's money. He needs government-based factors for discounting them, and he is not sure which curves he can choose from.

The `interest_rate_curve` tool on LSEG's LFA MCP Server, reached through the LSEG Financial Analytics Plugin, provides government yield curves. It is a two-phase tool. In the first phase it lists the available curves, which settles his uncertainty about what is on offer. In the second phase it calculates the curve points. The results include par rates, zero rates, discount factors and forward rates. The discount factors are the numbers he multiplies against each future payment, and the other three outputs describe the same curve from different angles.